**Besides legal search, I believe the Vasara plugin also has tools for projects and something called insight grids. Have I got that right?**

You have. The tool list for Vasara, the Claude marketplace plugin for Lithuanian and EU legal research, includes seven project and insight-grid tools. "Insight grid" is the term that appears in the tool names themselves. The seven are:

- `select-project-or-grid`
- `get-project-documents-list`
- `get-project-document-content`
- `list-project-insight-grids`
- `get-insight-grid-snapshot`
- `calculate-insight-grid`
- `query-insight-grid-cells`

They appear in the same list as the case-law and legislation tools. Vasara's listing describes the plugin as read-only, saying that it doesn't create, edit or submit anything.